A finance team wants the AI assistant in its spreadsheets and has no use for it in slide decks. Kofi, their IT lead, deleted the one line about presentations that he found near the top of the file and asks whether that finished the job.

It did not. The Claude Office add-in manifest generated by Anthropic's `claude-for-msft-365-install` plugin declares its host apps in two parallel lists, and PowerPoint appears in both as `Presentation`. The top-level `<Hosts>` list uses `Name="Presentation"`. The list under `<VersionOverrides>` uses `xsi:type="Presentation"`, and that entry spans several lines, so the whole block has to go:

```xml
<Host xsi:type="Presentation">...</Host>
```

Removing the `<Host>` element from only one list leaves the manifest inconsistent. Kofi deletes both entries directly in `manifest.xml` and then re-validates with `npx --yes office-addin-manifest validate manifest.xml`.